Messages, canvases and files that Claude posted remain in Slack, governed by the workspace's retention settings, after a workspace stops using Claude Tag's Slack app. The workspace's Claude data held on Anthropic's side is what gets deleted. Disconnecting the workspace from the Claude console deletes that data, and so does uninstalling the Claude app, which also takes the app out of Slack. The uninstall result can differ on a connected Enterprise Grid whose org-wide installation covers the same workspace, where deletion is not guaranteed.